Restricting a field to listed values (`enum`) or one value (`const`), combining subschemas (`anyOf`, `allOf`) and reusing definitions (`$ref` with `$defs`) are all possible in a schema sent to the Claude API. The fields themselves may be strings, integers, numbers, booleans, nulls, arrays or objects. These types and keywords belong to the subset of JSON Schema that Claude's structured outputs feature supports.